**From a plain Java class to a checked JSON schema**

Only part of the JSON Schema language is supported by Claude structured outputs, so a schema has to stay within that subset. Java developers describe the desired response as a class, for example:

```java
static class BookList {
    public List<String> books;
}
```

The Claude Java SDK generates the schema from the class on its own, aiming to line up with the supported subset, and the result is validated in the same step. The builder call that receives the class and performs that check is `outputConfig(Class<T>)`, written here as `.outputConfig(BookList.class)`.